**I figured only server-side 5xx errors get retried and every 4xx is final. True for the Anthropic Python SDK?**

That's only partly right. Three 4xx statuses are on the SDK's default retry list. The full set that the Anthropic Python SDK retries is:

- connection errors
- timeouts
- 408 Request Timeout
- 409 Conflict
- 429 Too Many Requests
- 5xx server errors

The status also isn't always the deciding factor. When a response from the Claude API carries an `x-should-retry` header, whose value is `true` or `false`, the SDK follows that header instead of the status. A 429 marked `x-should-retry: false` would not be retried, for example. By default, retried errors get up to two further attempts.